Claude Opus 5 thinks by default, which means that a Claude API request with no `thinking` field gets adaptive thinking. Switching it off takes two things together: an effort level no higher than `high`, and an explicit `thinking: {type: "disabled"}`. Pairing that setting with the `xhigh` or `max` effort level produces a 400.

Claude Opus 5 rejects this pairing:

```json
{
  "thinking": {"type": "disabled"},
  "output_config": {"effort": "max"}
}
```

Lowering `effort` to `high` or below makes the disabled setting acceptable.